**Checklist: preparing to measure preserved thinking on Claude Fable 5.2**

Preserved thinking rejects or drops replayed `thinking` blocks whose preceding conversation has changed. Work through this list before replaying traffic captured on an older model against Claude Fable 5.2.

**1. Expect enforcement.** Claude Fable 5.2, Claude Mythos 5.2 and the 5.6 models enforce the check for all accounts and have no record-only mode. Claude Mythos 5.1 enforces it by default.

**2. Split the traffic into classes.** An interactive chat path and a background agent loop are two harnesses even when they share an API key. Each gets its own break profile (the record of where conversations lose their reasoning), its own fixes and its own validation runs.

**3. List the shapes to convert.** Claude Fable 5.2 refuses these before the check is reached:

| Request part | Rejected form |
|---|---|
| `thinking.type` | `enabled` or `disabled` |
| `tool_choice` | forced, as `any` or `tool` |
| Last message | an assistant prefill |
| `temperature`, `top_p`, `top_k` | non-default values |

The drop-block probe, the script that replays captures and counts dropped blocks, does not alter a prefill. The resulting 400 appears in its "not evaluated" line.

**4. Set aside what cannot be converted.** Two more things draw a 400 on Claude Fable 5.2: a `computer_20251124` tool on platforms other than Amazon Bedrock, and an advisor that is neither `claude-fable-5-2` nor `claude-mythos-5-2`. Rewriting the capture won't get around either one. Measure that traffic on the model it uses now, provided that model runs the check.